`version` is a read-only Number on each entry of `items` in the `anthropic_beta_agents` data source, which belongs to the Anthropic Terraform provider (public beta) and lists Claude Managed Agents agents. It gives the agent's current version. The count starts at 1 and increments when the agent is modified.

```hcl
data "anthropic_beta_agents" "all" {}

output "first_agent_version" {
  value = data.anthropic_beta_agents.all.items[0].version
}
```